A plumbing contractor suspects that his assistant and his partner both entered the same supplier bill in Xero, yet a look through the month's bank activity shows nothing repeated. According to the gotchas reference of the month-end-prep skill in Anthropic's small-business plugin, that clean result does not rule out the problem. A bill entered twice in Xero sits as two unpaid documents and produces no bank line until one of them is paid.

A bank-side scan therefore reports the ledger clean while the duplicate waits to be paid twice. The reference shows this as its Bad example: "Scanned 212 bank transactions for the month. No duplicate pairs found." The duplicate is in the bills list, not the bank feed. For a Xero ledger, the skill has Claude scan bills and invoices instead, which is where the contractor's two entries would sit.